`output_config.task_budget.remaining` triggers a 400 in two places once on-demand compaction is in use. On-demand compaction is the Claude API beta `compact-2026-09-04`, where the server summarizes earlier messages into a signed `compaction` block. The first place is the compaction request itself. The second is any request that includes the returned block, so the restriction continues to apply to later turns of the compacted conversation, well after the summary call has finished.